The Compliance API is set up in a fixed order, according to Anthropic's changelog. An admin of an eligible organization first turns it on from the Compliance page in Claude Console. Then, on the Claude API, the admin creates a new Admin API key. The order matters because only keys created after the Compliance API is on can read the Activity Feed; an Admin API key made earlier cannot read it.